**How do I see the Message Batches I've already submitted to the Claude API?**

Send a `GET` request to `/v1/messages/batches`. This is the List Message Batches endpoint, which appears in the beta part of the Claude API reference. It lists all Message Batches within a Workspace, so what you get back is scoped to a single Workspace. Ordering runs from newest to oldest: the most recently created batches are returned first, which means a batch you just submitted shows up at the start of the `data` array in the response. Results come back one page at a time, with 20 batches per page unless you set the `limit` query parameter to another value.